`CLAUDE-SECURITY-PREVIOUS.json` is the file in which the ci-review skill of the Claude Security plugin for Claude Code records its re-check of previously reported findings. For each `previous_findings` entry with no matching `claudeSecurityPluginFindingId` and `line` in the new `CLAUDE-SECURITY-RESULTS.jsonl`, the skill reads the code with the Read tool and adds one object to a JSON array. The status is `fixed` only when the code was read and the flaw is gone. It is `not_reassessed` otherwise, with the note saying whether the flaw remains or the skill cannot tell.

```
{"claudeSecurityPluginFindingId": "<id>", "line": <the entry's line>, "status": "fixed" | "not_reassessed", "note": "<one sentence>"}
```